**Code review: paging through project attachments (Claude Compliance API, Python with `requests`)**

The submitted function calls List project attachments, with `url` set to `https://api.anthropic.com/v1/compliance/apps/projects/{project_id}/attachments`:

```python
def all_attachments(url, headers):
    items, offset = [], 0
    while True:
        body = requests.get(url, headers=headers,
                            params={"limit": 500, "page": offset}).json()
        items += body["data"]
        if not body["data"]:
            return items
        offset = int(body["next_page"])
```

**The limit is out of range.** `limit` accepts 1 through 100 and defaults to 20, so 500 exceeds the maximum.

**The token is being parsed.** `page` is not an offset. It takes the `next_page` value of the previous response, an opaque string whose format may change without notice. Remove the `int()` call and omit `page` from the first request.

**The stop condition is wrong.** The response consists of `data`, `has_more` (a boolean) and `next_page` (a string or null). `has_more` reports whether more records exist, so test that.

```python
def all_attachments(url, headers):
    items, params = [], {"limit": 100}
    while True:
        body = requests.get(url, headers=headers, params=params).json()
        items += body["data"]
        if not body["has_more"]:
            return items
        params["page"] = body["next_page"]
```

Two notes apply to callers. `data` holds `ProjectFile` or `ProjectDoc` objects already sorted chronologically by `created_at`, with `id` as the tie-breaker. Be careful about caching file IDs as well: they are opaque, and in a project whose `is_coordinated` is true (where IDs begin with `claude_proj_file_`), saving a file replaces its `id` and `created_at`, and the previous `id` is then not found.